"Only 1 connection allowed" heads the list of critical gotchas for Zoom Realtime Media Streams (RTMS) in the zoom-rtms skill, which belongs to the partner-built Zoom plugin of the GitHub repository anthropics/knowledge-work-plugins. The warning is that a new connection kicks out the existing one. The skill's remedy is for the backend that receives the live media to track its active sessions.